"Only use this tool from inside a script," reads a paragraph in the system prompt of a podcast search product. The tool returns full episode transcripts, and the developer wants sandboxed code to fetch and sift them.

The Claude API lets the tool definition express that preference. Set `allowed_callers`, the array of callers permitted to invoke the tool, and leave `"direct"` out of it:

```json
"allowed_callers": ["code_execution_20260120"]
```

Omitting `"direct"` guides Claude to call the transcript tool only from within code execution. The listed value covers code running in a `code_execution_20260120` or later sandbox. The property has to be written out, because dropping it entirely restores the `"direct"` default. To see who made a given call, read the `caller` field on the response's `tool_use` block. A user-defined tool that lists this caller can't also set `strict: true`.